A tailoring shop's first agent prototype only looked up fabric colours, using example code lifted straight from Anthropic's README. The owner now wants it to send cutting jobs to the workshop as well, and cut cloth cannot be uncut. Is the example still enough?

The sample is "Reference: Custom Tool Loop", found in the Python and TypeScript READMEs. It works with Claude Managed Agents sessions created with async tools, the setting under which the agent keeps going while calls run. It keeps no record of the calls it has handled, however, and several idle events can list the same call, including one already started.

For the colour lookup, which is safe to repeat, the loop is sufficient unchanged. The cutting tool needs a record added: each call's event ID stored before the call starts and its result stored before it is sent, in storage that outlives the client.